Once a month, Hana swaps the token that her company's agent uses to reach an MCP server. Her script compares the reply with the new token, and the check fails every time because the token is nowhere in the reply.

That absence is expected with the Claude API's Update a Credential endpoint (beta, header `anthropic-beta: managed-agents-2026-04-01`). Sensitive fields of a vault credential are never returned in responses. For a static bearer credential, Hana posts the replacement token to `/v1/vaults/{vault_id}/credentials/{credential_id}`:

```json
{"auth": {"type": "static_bearer", "token": "NEW_TOKEN"}}
```

In a sample response, `auth` holds only the type and the server address:

```json
"auth": {
  "mcp_server_url": "https://example-server.modelcontextprotocol.io/sse",
  "type": "static_bearer"
}
```

Her script should look for the HTTP 200 status and drop the token comparison. The `type` she sends must match the credential's current type, and `mcp_server_url` cannot be changed.